Priya has just joined a sell-side research team, and her senior analyst keeps asking which events are coming up that could move the stocks they follow. She wants one quick way to look at that list of dates, and to change it when something shifts.

Anthropic's GitHub repository anthropics/financial-services has a command for this. Its equity-research vertical plugin, a bundle of skills, slash commands and data connectors, includes a slash command called `catalysts`. The definition lives at `plugins/vertical-plugins/equity-research/commands/catalysts.md`, and its description states the purpose:

```
description: View or update the catalyst calendar
```

The one command therefore covers both of Priya's needs, reading the calendar and revising it. The repository says its agents draft analyst work product for review by a qualified professional, and that users are responsible for verifying outputs.